The monthly staff update that Claude Cowork drafted for Imani, a restaurant group's HR lead, is accurate but arranged differently from hers. She also rereads every line with equal care because she cannot tell which parts are shaky.

Two practices in Claude Cowork address these problems. The first is adding an example to match: Imani drops an update she likes into the working folder, and Claude matches its structure and voice. The second is asking Claude to mark its uncertainty by adding this phrase to the prompt:

```
flag anything you're not confident about
```

The flags tell her where to look first when she reviews the draft. Both practices belong to the "Write in my voice" workflow, in which a profile of how a person writes is saved as a skill named /my-voice.